**I assumed Claude Tag is useless until our admin hooks up Drive and Salesforce. Should we just wait?**

There's no need to wait. Three kinds of marketing work in Claude Tag need no connection at all: channel recaps, drafts and brand voice rules. They work on Slack content alone. In a channel with nothing connected, you can already post something like this:

```text
@Claude catch me up on this channel since Monday: what got decided, what's still open, and anything waiting on marketing.
```

Connections matter when the information lives outside Slack. Answering policy questions from written docs uses a knowledge and docs connection such as Google Drive, and reading leads or deals uses a go-to-market connection such as Salesforce.